**`claude_code.session.count` as a telemetry check**

`claude_code.session.count` is a metric that Claude Code emits when a session starts, which makes it the way to confirm that an OpenTelemetry metrics configuration took effect. Set the telemetry environment variables before running `claude`, start a session, and look for the metric in the backend. A logs-only setup is verified differently: submit a prompt and check for the `claude_code.user_prompt` event.

```bash
export CLAUDE_CODE_ENABLE_TELEMETRY=1
export OTEL_METRICS_EXPORTER=otlp
export OTEL_EXPORTER_OTLP_PROTOCOL=grpc
export OTEL_EXPORTER_OTLP_ENDPOINT=http://localhost:4317
claude
```